**Q: With matter workspaces turned on, what does the corporate-legal board-minutes skill read, and where do its drafts end up?**

When matter workspaces are enabled, the board-minutes skill in Anthropic's corporate-legal plugin (from the claude-for-legal repository) loads the active matter's `matter.md` file for matter-specific context and overrides. Its outputs go into that matter's own folder:

```
~/.claude/plugins/config/claude-for-legal/corporate-legal/matters/<matter-slug>/
```

There is also a boundary between matters. The skill instructs Claude never to read another matter's files unless `Cross-matter context` is `on`. These rules apply only when workspaces are enabled; with `Enabled` at `✗`, the default for in-house users, the skill works from practice-level context.